"Should everyone get the same 'want a demo?' email?" asks the only salesperson at a small IT services firm. One prospect wrote back with a question, another browses the website silently, and a third merely opened a message.

In Anthropic's Small Business plugin, the happy-path example of the lead-triage skill gives each sample lead a different next step based on its signal. Sarah Chen replied asking about API limits, so the advice is to open with her question and offer a 20-minute demo to walk through the limits live. Marcus Webb, a good fit, visited the pricing page twice that week without answering outreach, so he gets a softer touch: a case study instead of another demo ask. Priya Nair opened the intro email, never replied and is approaching stale, so she gets one more value-add touch, an ROI one-pager, before being deprioritized.